**Claude Opus 5.6 reasoning stays with Claude Opus 5.6**

Claude Opus 5.6 reasoning is not carried over to any other model. That holds for every kind of switch away from it in the Messages API, including a rollback to a previous model and a refusal fallback, where a refused request is retried on another model. The reasoning isn't lost for good, however. If the conversation later returns to Claude Opus 5.6, the model reads its own thinking blocks again, which is one reason to keep sending the full history throughout.